Enterprise Frontier Safeguards (EFS) is set up differently for customer traffic and for internal use. Offering EFS to the customers you serve with Claude is in beta and has its own setup. Using EFS for work done by your own team means getting EFS for your internal organization. A further exception depends on terms: a company that accepted the zero data retention (ZDR) terms alone, without the EFS terms, follows the User profiles guide in place of the EFS-for-customers setup.